When the certificate authority (CA) key for a Claude Enterprise MCP tunnel sits in your own certificate system, the tunnel stack's setup component doesn't handle the proxy's server certificate. Issuing, checking and renewing that certificate are up to you. The CA is also yours to create, after which an Owner adds it. This division of duties defines the option named your own server certificate.